A Python developer who wants Claude to be able to skip an argument of a Claude Agent SDK custom tool cannot do it with the shorthand name-to-type dict, because every key in that dict is mandatory. The fix has three parts: pass a full JSON Schema dict to the `@tool` decorator, keep the argument out of `required`, and fetch it in the handler through `args.get()` with a default value.

```python
from typing import Any
from claude_agent_sdk import tool


@tool(
    "get_precipitation_chance",
    "Get the hourly precipitation probability for a location",
    {
        "type": "object",
        "properties": {
            "latitude": {"type": "number"},
            "longitude": {"type": "number"},
            "hours": {"type": "integer"},
        },
        "required": ["latitude", "longitude"],
    },
)
async def get_precipitation_chance(args: dict[str, Any]) -> dict[str, Any]:
    hours = args.get("hours", 12)
    return {"content": [{"type": "text", "text": f"Next {hours} hours: ..."}]}
```